The `browser` value of `inferenceFoundryAuthFlow` makes Claude Desktop on 3P run Entra ID sign-in for the Foundry provider in the system browser. To use it, register `http://127.0.0.1/callback` under "Mobile and desktop applications" in the Entra ID app registration. The flow works even when "Allow public client flows" is disabled, and Conditional Access policies that block device-code sign-in have no effect on it.